**Testing a custom Claude CLI build with the Python SDK**

Development and testing against custom builds of the Claude CLI became possible in the Python Claude Agent SDK with release 0.1.7. That release added local Claude CLI support, which let the SDK use a copy of the CLI installed locally on the machine. The path that it supported for this local installation was `~/.claude/local/claude`.